A field services company tags technicians' phone conversations with Claude for a separate report. The count looks low, even though the developer knows many technicians work from phones.

The tag relies on `source.client`, the app-kind field that Inference hooks send to a Claude Enterprise organization's AI security server along with each request awaiting an allow or deny verdict. That value can be `null` or absent for any app, including a mobile one, and also for connection tests, scripts, and scheduled runs. The server needs a default policy for that case. New values might appear, and an unrecognized one should be treated as `null`.

Remote control adds another gap: when a user drives a session on their computer from a phone, the value can be the computer's, such as `"cli"`. This Python code normalizes the field:

```python
KNOWN = {"mobile", "desktop", "web", "cli", "ide"}
client = frame["source"].get("client")
if client not in KNOWN:
    client = None  # default policy applies
```